**`TryPickRefusal` on beta messages in the Anthropic C# SDK**

`TryPickRefusal` checks whether the `StopDetails` of a beta message holds a refusal and, when it does, supplies that refusal through an `out` variable. It is the way to reach a refusal's `Category` as of Anthropic C# SDK 13.25.0 (2026-12-22), the release that turned `StopDetails` on beta messages into the `BetaStopDetails` union, a value that can be one of several types.

```csharp
message.StopDetails?.TryPickRefusal(out var refusal) == true ? refusal.Category : null
```

The expression evaluates to `null` when `StopDetails` is null or holds something other than a refusal.